**Clearing the "thanks, got it" replies**

Every morning a recruiter types a dozen near-identical notes confirming that a message arrived. He keeps a text file of stock sentences to paste from.

Inbox triage in the Claude for Outlook add-in covers these. When he asks what needs his attention, Claude sorts his unread mail into action items for him, items Claude can handle, and noise. Short acknowledgments belong to the middle group, and each item there comes with an action that Claude proposes. Claude drafts the replies when he says so, for example with "Draft replies for everything you can handle".

The drafts land unsent in Outlook, because the add-in never sends mail. He reviews them and clicks Send himself. Claude for Outlook is generally available on Pro, Max, Team, and Enterprise plans, is not on Free, and triages only his own mailbox.